Five price tiers cover the older Claude Fable, Opus and Sonnet models that have 1M tokens of context and 128K max output. Each tier is a base price per million input tokens, then per million output tokens. At $2 / $10 sit Claude Sonnet 5.5 and Claude Sonnet 5, and at $3 / $15 sits Claude Sonnet 4.6. The $4 / $20 tier holds Claude Opus 5.5. Claude Opus 5, 4.8, 4.7 and 4.6 share $5 / $25. The top tier, $10 / $50, holds Claude Fable 5.1 and Claude Fable 5.